Searching for a domain, getting a purchase quote, starting the purchase and checking its status each have a matching tool name: `search-domains`, `quote-domain-purchase`, `purchase-domain` and `get-domain-purchase-status`. Payment itself is left to the user on the Muumuu Domain site. These four finding-and-buying tools belong to GMO Pepabo's MuuMuu Domain plugin, which connects to the Muumuu Domain registration service.